**`Settings` type additions in 0.3.312 and 0.3.314**

The `Settings` type in the Claude Agent SDK for TypeScript gained four fields in version 0.3.312 and one more in version 0.3.314. The 0.3.312 additions were `autoMode`, `skipAutoPermissionPrompt`, `useAutoModeDuringPlan` and `permissions.disableAutoMode`. The 0.3.314 addition was `permissions.blockWritesOutsideWorkingDirectories`. Two of the five sit under `permissions`, one from each release.